**`programs.efs` in user profile lists**

`programs.efs`, the user profile field that holds a customer's Enterprise Frontier Safeguards (EFS) status on Claude Platform, is not filled in when user profiles are listed. A list returns it as `null`, which appears as `None` in Python and Rust, `nil` in Ruby, and `Optional.empty()` in Java. A platform that offers EFS gets the status by retrieving each profile individually:

```
GET /v1/user_profiles/{id}
```